**Q: I'm working through the Claude Cookbook's RAG notebook. Where's the test data, and what does each record look like?**

The Claude Cookbook guide on retrieval augmented generation (RAG), published July 2, 2024, keeps its evaluation set at `evaluation/docs_evaluation_dataset.json`. The file holds 100 items, and each item has four fields:

- `id`: an identifier such as `"efc09699"`
- `question`: the query put to the system
- `correct_chunks`: a list of documentation URLs with section anchors that retrieval should return
- `correct_answer`: the ground truth answer

You can load it in Python like this:

```python
import json

with open("evaluation/docs_evaluation_dataset.json") as f:
    eval_data = json.load(f)
```

One example `correct_chunks` entry is `https://docs.claude.com/en/docs/test-and-evaluate/eval-tool#creating-test-cases`. An item can list several such links, since some questions need more than one chunk to answer.